A backend developer pulls text from the same long document several times a day while testing. He searches his disk for a saved copy of the earlier result and finds nothing.

He finds nothing because the doc-extract skill in Anthropic's Claude for Healthcare plugin keeps no state. It is one script that reads an input file, prints JSON to stdout and writes nothing to disk. The skill describes this design as PHI-safe (PHI is protected health information), on the grounds that it uses no caches and no temp files. Any caching belongs to the caller.

To reuse results, the developer has to capture what the script prints and store it in his own code:

```bash
bun <this skill dir>/scripts/extract.ts <input-file> [--content-type <mime>]
```

The plugin's contracts skill follows the same division: it uses doc-extract and keeps its ingest caching on the contracts side.